Claude for Manufacturing, a plugin on the claude.com marketplace, reaches plant data in three ways. It works with Microsoft 365, Oracle NetSuite, Infor M3 and Autodesk Fusion, provided that those systems have been connected first. Any other system is connected through its custom-connector skill. When a system has no connector at all, the plugin runs on scheduled file exports instead.